Five short, self-contained reference files cover the topics of configuring @Claude, and Claude is told to read the relevant one for whatever the user has asked. They live in one directory, alongside the file that points to them. That file, which calls the skill an index, is the `SKILL.md` of `config-guide` in the claude-tag-troubleshoot plugin.